# Four misconceptions about `wag` credentials

A `wag` credential in a Claude Managed Agents vault turns on workload authorization grants, a beta feature available by request: Anthropic signs a short-lived JWT that identifies the agent and exchanges it for an access token to an MCP server. Several assumptions about it turn out to be wrong.

**"My code has to refresh the token."** Anthropic handles both the first request and the renewals. It obtains a token when a call first needs one, then obtains a fresh one as expiry approaches or after the MCP server returns a 401.

**"A new session clears a refusal."** It doesn't. Once the authorization server has refused a grant, Anthropic backs off before sending another, and the backoff covers new sessions too. Sending the session one more message is the normal way to try again. Replacing the credential is the way to request a token right away.

**"This credential type has its own matching logic."** When some other credential matches the same server, a `wag` credential is treated like any other MCP credential. That is true of duplicates inside one vault and of matches spread over several vaults.

**"No stored secret means zero data retention."** The two are unrelated. The feature is not eligible for zero data retention (ZDR), because a session is a stateful resource whose transcript persists until you delete it. Self-hosted Managed Agents under Legacy ZDR are the one exception. HIPAA eligibility is absent as well, here and in every other Managed Agents sub-feature. The endpoints covered are `/v1/agents`, `/v1/sessions`, and `/v1/environments`.